**My users keep pasting the whole Zoom invite URL into the box meant for the meeting ID. I assume that with the Zoom Meeting SDK for Web I have to make them type just the digits?**

No. The Zoom Meeting SDK Web skill, in the partner-built Zoom plugin of Anthropic's knowledge-work-plugins repository, includes a helper so that users can paste full invite links. An `input` event listener on the `meeting_number` field strips non-digit characters from the pasted text, then matches the regex `/([0-9]{9,11})/`, since the helper treats a meeting number as 9 to 11 digits.

```javascript
document.getElementById('meeting_number').addEventListener('input', (e) => {
  // Extract meeting number (9-11 digits)
  let meetingNumber = e.target.value.replace(/([^0-9])+/i, '');
  if (meetingNumber.match(/([0-9]{9,11})/)) {
    meetingNumber = meetingNumber.match(/([0-9]{9,11})/)[1];
  }
});
```

On a match, `meetingNumber` ends up holding the captured digits.